`connect-mailopoly` is a component of the Mailopoly plugin, which is listed in the Claude marketplace on claude.com and connects a user's email accounts to an AI assistant. The component signs the user in to Mailopoly so that Mailopoly's email tools work. Its description says to use it when the user asks to connect, sign in to, log in to or set up Mailopoly.